**What actually happens when Anthropic opens a Safety Case with us?**

*I'm new to Enterprise Frontier Safeguards and was told we'll receive "Safety Cases." Is that an email or a ticket? What do we do with one?*

Think of it as an exchange of files. In Enterprise Frontier Safeguards, which is in beta, a Safety Case asks your team to investigate a set of messages. Anthropic writes the case as a JSON file to your Case bucket, the one you select under **Safety Case and Transcript storage**. It adds a Transcript file for every message it has a copy of. Your team investigates and writes a response file into that same bucket, and Anthropic then closes the case. Anthropic can also write Safety Notices, which are messages about your Safety Cases.